Where Chat and Cowork unified usage (Cowork's features within claude.ai chat) appears in the Claude Enterprise Analytics API depends on which data you request. Activity summaries give it three counts, one each for daily, weekly, and monthly active users: `chat_cowork_unified_daily_active_user_count`, `chat_cowork_unified_weekly_active_user_count`, and `chat_cowork_unified_monthly_active_user_count`. For user activity, or for usage of skills, connectors, and plugins, look inside the object named `chat_cowork_unified_metrics`.